A turn that finishes without rescheduling now ends a self-paced `/loop` in Claude Code. Release 2.1.319 made this change, replacing the earlier handling in which Claude Code scheduled a fallback wakeup instead. Users who want the fallback wakeup back can keep the old behavior through an environment variable, by setting `CLAUDE_CODE_LOOP_KEEPALIVE` to `1`:

```
CLAUDE_CODE_LOOP_KEEPALIVE=1
```